**Decision guide: can this event be sent to a Managed Agents session now?**

With Claude Managed Agents, `client.beta.sessions.events.send()` (the beta SDK method) usually needs no status check. Two states restrict it to *settle events*, which at a budget pause are `user.tool_confirmation`, `user.tool_result`, `user.custom_tool_result` and `user.interrupt`.

| Session state | `user.message` | `user.interrupt` |
| --- | --- | --- |
| Agent is working | Queued on the server, processed in order | Skips pending messages and forces `idle` |
| Already `idle` after a finished turn | Accepted | Normally a no-op |
| A call is waiting on you (`stop_reason: requires_action`) | 400, though usually accepted with async tools | Accepted as a settle event |
| Paused at its budget (`budget_reached`) | 400 | Accepted and ignored |

**Sending a follow-up during work:** send it. Nothing requires waiting for the earlier response.

**Getting a 400 at `requires_action`:** answer the pending call first, then send the message.

**Trying to stop a session at its budget pause:** the interrupt has no effect. It is never persisted, and an active outcome (a rubric-graded iterate loop) is not marked as interrupted.

**Finding a self-hosted session stuck at `idle`:** here an interrupt does useful work. If the worker on a self-hosted environment failed the work item it claimed, for instance on a memory-store mount error, the session shows `stop_reason: requires_action` with no error event. Sending `user.interrupt` re-queues the work so that the next worker claim picks it up.